**Why an installed app still fetches files**

A network engineer at a manufacturing plant notices freshly imaged laptops contacting an outside host after Claude has been installed. He had assumed that installing the app put everything on the device, and he is considering blocking the traffic.

The requests are expected. Claude Desktop on third-party (3P) downloads two components from `downloads.claude.ai` whenever a device does not have the versions the app needs: the VM workspace bundle and the Claude CLI binary, which is the agent helper. If these downloads fail, chats, tasks, and Code sessions can fail to start.

He should allow Claude Desktop itself, not only browsers, to reach `downloads.claude.ai`. The download follows the app's proxy settings, and the workspace bundle is more than 1 GB. On a network that cannot allow these downloads, the option is to deploy the offline installer.